**Setting up Claude through Microsoft Foundry in a fresh virtualenv, and I can't find the add-on package for it. Am I missing something obvious?**

Nothing is missing, because there is no add-on to find. Microsoft Foundry support is built into the base package of the Anthropic Python SDK, so this is the whole install:

```bash
pip install anthropic
```

Foundry differs from the other clouds here. The AWS integrations come from extras (`bedrock` for Amazon Bedrock, `aws` for Claude Platform on AWS), and so do the Google Cloud ones (`vertex` for Google managed, `google_cloud` for Anthropic managed). Those are written in brackets, for example `pip install "anthropic[bedrock]"`.